The file `production-ready-agent/seed/memories/brightline.md`, in Anthropic's GitHub repository anthropics/cwc-workshops, is a seed memory entry for Deal Desk, a Claude Managed Agents workshop sample. Titled "Brightline Motion - WALKED (2025)", it describes an invented acquisition of a robotics integrator that the buyer abandoned. Deal Desk's coordinator agent reads prior-deal lessons of this kind from a memory store while it runs a multi-agent M&A research team. Brightline Motion and its financials are fictitious, like every company in the workshop.